**Q: Artifact activity in the Claude org Analytics API: do I need to page through a top-N list?**

No. Artifact activity in the Claude platform's organization Analytics API comes back as the full set of non-empty buckets, not as a ranked or paginated list. The reason is that artifacts form a small, finite cube. One dimension is the canonical MIME type, which has 8 values including `other`. The second dimension is whether the artifact is shared or private. Each `AnalyticsArtifactActivity` object covers one (`artifact_type`, `is_shared`) combination on a given day, and since so few combinations exist, the response lists every one that has activity. Empty buckets are not part of that set.